**Q: We set `HTTPS_PROXY` in Claude Code's managed settings, but our laptops also have a system proxy. Do Claude Desktop sessions use our variables?**

Yes, in third-party (3P) deployments from Claude Desktop v1.44121.1 (2026-09-02). That release changed `HTTPS_PROXY`, `HTTP_PROXY`, and `NO_PROXY` so that they apply to Chat, Cowork, and Code sessions even when the computer has a system proxy configured.

The variables must be set in the `env` block of Claude Code's managed settings, meaning either `managed-settings.json` or your organization's server-managed Claude Code settings. An example with a placeholder address:

```json
{
  "env": {
    "HTTPS_PROXY": "http://proxy.example.com:8080"
  }
}
```